"26" on one line and "M" on the next is a figure separated from its unit, and it counts as a visible defect, as does a word split mid-word. So do overlaps, footers or citations hitting the content above, spacing below 0.3" between elements or 0.5" at edges, uneven gaps, inconsistent columns, weak contrast in icons or text, narrow boxes that wrap excessively, a template underline misplaced by a two-line title, and remaining placeholders. Same-type slides also get compared side by side. All appear in the visual QA checklist of Anthropic's `pptx` skill (anthropics/skills).